**`healthState` as the regeneration test**

`healthState` is a property of each item in a Fusion model's timeline, and the CAD adapter reference in the Claude for Manufacturing plugin uses it as the test of whether a model regenerated correctly. After a parameter change, any timeline item that is not healthy makes the variant a failed variant. Such a variant is recorded as failed and is never measured.